**A 401 error when a Java client has no credential**

The Claude API answers with a 401 error when a request from the Anthropic Java SDK arrives without a credential. Neither `apiKey()` nor `authToken()` has a default value, but calling one of them is not the only way to authenticate. A credential from signing in with the CLI, or from Workload Identity Federation, can be located for you. The method that performs this lookup is `fromEnv()`, available as `AnthropicOkHttpClient.fromEnv()` or as a step on `AnthropicOkHttpClient.builder()`.